`client.beta.memory_stores.memories.list(store.id, ...)` in the Claude API Python SDK lists the contents of a Managed Agents memory store, a public-beta collection of text documents kept across sessions. Its results mix two entry types. A `Memory` entry has `type: "memory"` and represents one stored text file. A `MemoryPrefix` entry has `type: "memory_prefix"` and carries just a `path`; it is a directory-like node that shows up when the listing is hierarchical.